A finance manager handed a junior colleague the job of loading counterparty names into TRES Finance, and now wants a quick account of how it went.

That account comes from the tres-import-contacts skill in the TRES Finance plugin for Claude Code, which presents a summary after all mutations complete. Mutations are the API calls that write names and tags to the address book. The summary has three parts:

- The total number of contacts imported successfully, meaning the name was set.
- The total number of contacts with tags set.
- Any failures, each listed with its address and error message.

The first two totals can differ without anything being wrong, because the skill sends the tag call only for rows that have tags. The failure list shows the manager which addresses did not go through and what error each one returned.